Linked billing on the Claude Platform (beta) has customers connect to third-party platforms through a flow that Anthropic hosts. Once linked, a customer has two ways to pay for the Claude API usage billed to its organization: drawing down from its existing Anthropic commitment, or paying as it goes.